**Opsera DevSecOps connects to a cloud platform. Does my code get sent there?**

According to the plugin's listing in the Claude plugin marketplace, it does not. The Opsera DevSecOps plugin connects to Opsera's cloud platform via MCP (the Model Context Protocol) and requires an Opsera account, but the listing states: "No source code is transmitted — only anonymous usage metadata is reported to the Opsera analytics dashboard." That is the listing's own claim, and it has two parts. Source code is not transmitted, and the only data reported to the Opsera analytics dashboard is usage metadata, which is anonymous.